**An inventory function that lives in your own app**

Say an agent adjusts stock levels through a function hosted in your application. Neither the sandbox nor Anthropic's servers run that function, so the checks you write are what restrain it. A permission policy on it also counts as a limit, provided your code acts on the outcome of every call. In Claude Managed Agents (beta), a tool that runs in your application like this is a custom tool.